**A report that says "Scheduled task skipped a step"**

After a full day of teaching, Ms. Okafor finds that her 10:00 AM Claude job finished with parts missing. It had asked for permission while she was in class.

Her job is a scheduled task, a prompt saved with a schedule, in the Claude tab of Claude Desktop on third-party (3P). When a run reaches a step that asks for approval, it waits at the prompt and the app notifies the user. A prompt that goes unanswered for two hours is declined, and every later prompt in that run is then declined at once. The run goes on without those steps and reports **Scheduled task skipped a step**. While the prompt waits, it also delays the task's next scheduled run.

Answering each prompt once with a lasting option, such as **Allow for all scheduled runs** for a connector tool, lets later runs finish unattended.